A C# service behind a dental-supply reorder agent models its memory reorganization job as a boolean, `IsDone`, and the support staff cannot tell a success from a crash or a deliberate stop.

The job is a Claude Managed Agents dream (research preview on the Claude API), which builds a new memory store from an existing one and past sessions. Its `Status` field (`status` outside C# and Go) has five values:

- `pending`: the dream was successfully created and is queued.
- `running`: the pipeline is processing.
- `completed`: it finished successfully, and `Outputs` holds the new memory store.
- `failed`: the run ended with an error.
- `canceled`: the run was canceled.

Replacing the boolean with these values separates the three endings that `IsDone` lumped together. Only `completed` signals a fully populated output store; `failed` and `canceled` leave partial contents.